An unattended `/claude-api latency-optimize` run is one where the user leaves and tells the workflow to continue alone, as in "find what you can, I'm out for two hours, keep it under fifty dollars". The named budget is consent to spend on Claude API calls up to that amount, and the named time is a limit as well. If no budget was given, the run does everything unbilled and leaves the paid measurement as a single step ready to approve.